Claude Managed Agents runs sessions in a workspace with Anthropic Human Review off only when three conditions are all true. First, Claude Platform is used directly, not through a cloud provider. Second, the workspace uses Enterprise Frontier Safeguards for the organization itself, not to offer it to the organization's customers. Third, the workspace has no user profile attached. Anthropic Human Review is the process in which a small Anthropic team reviews what automated safety monitoring finds.